PaperOffice is a plugin in the Claude marketplace, listed at claude.com/marketplace/plugins/paperoffice. It describes itself as "the headless DMS for Claude", where DMS stands for document management system, and its tagline reads "Built for companies. Ready for AI agents." Once it is added, Claude can search, read, extract, approve, send for signing and archive documents. That work happens in the user's own PaperOffice account and with the user's permissions.